One task may demand knowledge of a single field, and another may chain steps from several fields. Both cases start from a general-purpose Claude agent that lacks the domain's workflows, its context and its best practices. Supplying those through a reusable package produces a specialist, and combining packages handles the complex, multistep case. Agent Skills is the Claude feature that provides these packages.